For a conversational setup that checks prerequisites, helps write a BUILD_PLAN.md project specification, deploys the infrastructure and triggers the agent, the recommended route is to run `claude` in the repository of the archived Long-Horizon Coding Agent Demo. By default the demo builds an app named Canopy. Building something else depends on `PROJECT_NAME`, through which the agent locates build plans and configures the project.